A data team's SQL maintenance agent applies Claude's edits with one bare Python `replace` call. It always answers "done", whether it changed zero lines or five.

The edits are `str_replace` commands from the Claude API text editor tool (`str_replace_based_edit_tool`), and they should touch exactly one location. A safe Python implementation counts before it writes:

```python
def safe_replace(file_path, old_text, new_text):
    """Replace text only if there's exactly one match."""
    with open(file_path, "r", encoding="utf-8") as f:
        content = f.read()

    count = content.count(old_text)
    if count == 0:
        return "Error: No match found"
    elif count > 1:
        return f"Error: Found {count} matches"
    else:
        new_content = content.replace(old_text, new_text)
        with open(file_path, "w", encoding="utf-8", errors="replace") as f:
            f.write(new_content)
        return "Successfully replaced text"
```

The file is read as UTF-8, and `content.count(old_text)` picks the branch. Zero occurrences yield the no-match error, and more than one yields an error reporting the number found. Only a count of one leads to a write and the message "Successfully replaced text".